**Q: A teammate is taking over the Terraform for our Enterprise Frontier Safeguards S3 bucket. We run a 4,000-day review expiry. Anything to put in the handoff notes?**

Note that `review_expiry_days` has to be passed on every apply. In the Terraform file for Enterprise Frontier Safeguards (beta) customer-owned storage on Amazon S3, that value is the number of days after which Safety Case files and your team's responses expire. An apply that omits it goes back to the default of 2,555 days. For you, that would be a drop from 4,000. Because a new number also applies to files already in the bucket, a lower number can expire older files and remove earlier versions. Have your teammate pass 4,000 each time.